**Q: Backspace used to clear an artifact link from Claude Code's footer. It stopped working, so I bound a key to `footer:dismiss` myself, and still nothing happens. What's wrong with my file?**

The `footer:dismiss` line isn't an error, but it can't bring the behavior back. Before Claude Code v2.1.281, Backspace and Delete were bound to `footer:dismiss` in the `Footer` context, and they dismissed the selected artifact link from the footer. The action is now unbound, and binding a key to it has no effect.

A `keybindings.json` that names `footer:dismiss` remains valid, so you can leave the line in or delete it. Don't confuse it with `footer:close` (default `x`), a working action that stops the selected agent or workflow, or dismisses its row once it is no longer running.